Fallback after a streaming refusal comes in two forms on Claude Platform, and both are limited on Claude Haiku 5.5 (`claude-haiku-5-5`). A streaming refusal happens when a safety classifier stops a response while it streams, and fallback continues the request on another model. The server-side form, which retries inside the API, isn't available for Claude Haiku 5.5. The client-side form, which retries in the SDK, handles only some of the refusals in a Claude Haiku 5.5 stream. Some refused streams from this model therefore end with no answer from a second model.